An editor at a travel publisher, Jonas, is reviewing destination summaries drafted by Claude through Amazon Bedrock. He cares whether they go deep enough, stay on topic and avoid rambling, and he is thinking of asking two colleagues to read and rate a batch.

That plan is human grading, one of the three prompt evaluation approaches in Claude Academy's Claude with Amazon Bedrock course, alongside code graders and model graders. Human graders are people who manually review and score the model's outputs. They provide the most flexibility, and they are useful for evaluating general response quality, comprehensiveness, depth, conciseness and relevance, which covers what Jonas wants judged.

The drawback is the effort involved. Human grading is time-intensive and tedious, so Jonas should expect the review to take a real share of his colleagues' time.